A developer adapting an advisor workflow runs a test pull covering the past year, and a long-held fund comes back with a commitment of zero. She knows the client signed up for far more.

The `/alts-brief` skill in Anthropic's Claude for Financial Advisors plugin describes the cause. On some platforms, columns such as called-to-date, paid-in and total commitment are computed over the query window, so a trailing-12-month pull can understate called-to-date or return commitments as zero. The skill's rule is "Lifetime figures need lifetime windows." It tells Claude to:

- Pull cumulative figures with an inception-wide window
- Prefer a field that stores the lifetime total over one computed across a window
- Cross-check when two sources both carry the figure, and surface a disagreement rather than silently picking one
- State the window behind any windowed figure